# Choosing `memory` or `postgres` for a self-hosted Claude Managed Agents server

The `store.backend` value of a self-hosted Claude Managed Agents server changes which features and limits are available. Three questions expose the differences.

**Where will file contents live?** The Files API works only after `files.store.backend` has a value, and it has none by default. Choosing `azure`, `gcs`, or `s3` commits you to `store.backend: postgres`. The `directory` value suits servers that are on one host.

**How big are the workflow runs?** A dynamic workflow run is started by an agent and launches other agents. The defaults are the same on both stores, but the ceilings differ:

| Setting | What it caps | Default | Maximum on `postgres` | Maximum on `memory` |
| --- | --- | --- | --- | --- |
| `workflows.max_agents_per_run` | Agents that one run starts in total | `1000` | `10000` | `2000` |
| `workflows.max_live_threads_per_run` | Agents that one run has at once | `64` | `2000` | `128` |
| `workflows.max_live_threads` | Agents at once across one session's runs | `128` | `2000` | `128` |

All three have a minimum of `1`. A run that must start 5,000 agents, or have 200 at once, fits only on `postgres`. Exceeding the total ends the run in an error, whereas agents beyond the per-run live limit wait.

**How will concurrent turns be capped?** Each store has its own control. With `memory`, `limits.max_active_sessions` (`CMA_LIMITS__MAX_ACTIVE_SESSIONS`) is the most sessions that run a turn at once. It defaults to `64`, and `0` removes the cap. With `postgres`, `scheduler.max_concurrent_turns` (`CMA_SCHEDULER__MAX_CONCURRENT_TURNS`) is the most turns that one server runs at once. Its default is `128` and its minimum is `1`, so the `0` convention doesn't carry over.